Missing sound or picture in a Zoom web app can be narrowed down by listing input devices and checking permission states:

```javascript
const devices = await navigator.mediaDevices.enumerateDevices();
console.log('Audio inputs:', devices.filter(d => d.kind === 'audioinput'));
console.log('Video inputs:', devices.filter(d => d.kind === 'videoinput'));

const micPermission = await navigator.permissions.query({ name: 'microphone' });
const camPermission = await navigator.permissions.query({ name: 'camera' });
console.log('Mic:', micPermission.state);
console.log('Cam:', camPermission.state);
```

A failed join is examined differently: run `ZoomMtg.setLogLevel('verbose')`, print the signature and meeting number, and give `client.join` both `success` and `error` callbacks. The Zoom plugin's "SDK Logs & Troubleshooting" file, in Anthropic's knowledge-work-plugins repository, shows both methods.